`query_scanvi.predict()` returns predicted cell type labels from a fine-tuned scANVI query model in scArches label transfer. With `soft=True` it returns prediction probabilities instead, and their row maximum, `.max(axis=1)`, serves as a confidence score for each cell. The scvi-tools skill in Anthropic's bio-research plugin also saves the model's latent representation in `obsm["X_scANVI"]` at this step.

```python
predictions = query_scanvi.predict()
adata_query.obs["predicted_cell_type"] = predictions

soft_predictions = query_scanvi.predict(soft=True)
adata_query.obs["prediction_confidence"] = soft_predictions.max(axis=1)

adata_query.obsm["X_scANVI"] = query_scanvi.get_latent_representation()
```